A shipping line's assistant plans container loading for an entire vessel, and the developer wants Claude to hear "bay 12 of 40 planned" along the way. With async tools on the Claude Messages API, such messages are progress updates. Anthropic's async tool loop tutorial sends none, so two parts of its program need changes.

The code that waits for and collects results handles only calls that finish. It must handle new output as well.

The helper that adds results to `messages` also changes, following the guidance titled "After a response that you leave out". It has to tell a call's first running result, the immediate answer to a slow call, from a later progress update. Checking `status` won't do it, because the value is the same in both, so the helper needs another way. If the helper skips an update, the program keeps that output and sends no request.